**When the registered redirect URI says `localhost`**

Claude Desktop's browser sign-in for a bootstrap server, the HTTPS endpoint that returns per-user configuration, redirects to a loopback host. Just two hosts are allowed: `127.0.0.1` and `localhost`. The second is appropriate in one case only, which is an identity provider whose registered redirect URI names `localhost`. The choice is made with `redirectHost`, an attribute of the `bootstrapOidc` object that Claude Desktop has read from MDM profiles and the local configuration file since version 1.10628.0.